**Seeing the work drift and deciding whether to wait**

Halfway through a delegated press kit, Jonah, a publicist for a record label, notices in the progress updates that Claude is drawing on last year's artist bio and writing in a stiff corporate voice. His habit from chatbots is to let the response finish and then regenerate.

In Claude Cowork that habit is worth resisting. The user should watch Claude's plan and progress as it works and interrupt when it goes off track, whether the problem is the wrong source, the wrong format or the wrong tone. Cowork is built for course corrections, and the cost of a redirect is low.

Jonah jumps in right away: "Use the bio in the Spring Release folder, and make the tone casual." He doesn't have to wait for a finished press kit and start over.